A catering coordinator wants alerts only when one supplier writes something pressing, and she wonders in what order the checks should run.

The listener-creator skill in Anthropic's Email Agent Demo gives a handler template, the function a listener runs on each event, with three steps: filter by identity or sender and return early, classify with `context.callAgent()`, then act through context methods.

```typescript
if (!email.from.includes("example@email.com")) return;

const analysis = await context.callAgent<{ isUrgent: boolean; reason: string }>({
  prompt: `Is this email urgent?\nSubject: ${email.subject}\nBody: ${email.body.substring(0, 500)}`,
  schema: {
    type: "object",
    properties: { isUrgent: { type: "boolean" }, reason: { type: "string" } },
    required: ["isUrgent", "reason"]
  },
  model: "haiku"
});
if (!analysis.isUrgent) return;

await context.notify(`Urgent email: ${email.subject}\n${analysis.reason}`, { priority: "high" });
await context.starEmail(email.messageId);
```

With her supplier's address in the filter, mail from anyone else stops at the first line and never reaches the AI call.